Which teams can our tool actually edit? A developer at a water utility needs that answer before building a Python page where supervisors tidy up team names in the company's Claude Enterprise organization. Some teams were made by admins and others come from the login directory.

One Admin API call returns both kinds. `GET /v1/organizations/rbac_groups` lists the enterprise's groups and needs an Enterprise Admin API key with the `read:rbac_groups` scope. The Python SDK method sits under `client.beta`:

```python
client = anthropic.Anthropic()

groups = client.beta.organization.rbac_groups.list(limit=20)

for group in groups:
    editable = group.source_type == "direct"
    print(group.id, group.name, editable)
```

Groups with `source_type` of `direct` were created in claude.ai organization settings or through the API and can be modified. Groups marked `scim` belong to the identity provider, and attempts to rename, delete or change their membership return 400. Claude Console organizations do not have group endpoints.